**Caching parts of a Claude prompt independently**

Consider a research assistant built on the Claude Messages API. It has a set of tools, standing instructions that rarely change, retrieved knowledge base documents, and a chat history that grows with every turn. Prompt caching can treat these as four separate segments within a single request: tools first, then instructions, then documents, then the conversation. Each segment ends at an explicit cache breakpoint, which is a `cache_control` field on a tool or content block, and this arrangement uses all four breakpoints available.